Someone who needs a formal write-up of a proposed change, with its impact analyzed, its risks assessed and a plan for reversing it, can get one from Anthropic's Operations plugin. Typing `/change-request` and then describing the change starts the change-request skill. Its definition sits at `operations/skills/change-request/SKILL.md` in the anthropics/knowledge-work-plugins repository on GitHub, and its front matter includes these lines:

```
name: change-request
argument-hint: "<change description>"
```